An administrator in a GCC, GCC High, or DoD tenant can't use **Integrated apps** to put Claude in Excel, Word, and PowerPoint, since Microsoft leaves that page out of its government clouds. The route for these tenants is Microsoft's Centralized Deployment. To roll out the Claude for Microsoft 365 add-in for Claude for Government, an early access feature, the administrator opens the Microsoft 365 admin center and goes to **Settings > Add-ins**.